A `server_tool_use` block with no result, sitting beside a client `tool_use` block in a Claude API response, calls for a specific reply. Send a user message made up only of `tool_result` blocks answering the client tools (the ones your code runs), and leave the `tools` array the same. If Claude called the server tool directly, the API executes it during that request, and its result block opens the next response.